A nightly export has started dropping rows, and Samuel, a data engineer, is partway through rewriting that very module. He wants to know why it happens, but a pull request against code he is replacing would only get in his way.

With Claude Tag, the person asking decides how far Claude goes, and a diagnosis alone is an option. With Claude Tag in the channel and the repository connected, Samuel replies to the report, names the repository and asks for the cause only: "Find out why rows are dropped in data-export. Cause only, no fix." Claude posts its findings in the thread. It does not change code or open a pull request, so Samuel can fold the finding into his rewrite.